"Inline agent" is the term Claude Managed Agents (beta) uses for an agent that a workflow, a program written by the session's agent, defines on its own. The `agent` field of its thread has `type` `inline` and includes neither `id` nor `version`. The workflow supplies its system prompt, name and description, and the session agent's system prompt isn't used. When the workflow leaves the name out, the server assigns one.